Fatima leads quality assurance and wants a running tally of test runs across a whole Claude Code session, started at the beginning and consulted at the end.

The cross-event workflow in "Advanced Hook Use Cases", the plugin-dev toolkit's hook-development reference, coordinates hooks on three events. A SessionStart hook sets two counter files to 0:

```bash
echo "0" > /tmp/test-count-$$
echo "0" > /tmp/build-count-$$
```

A PostToolUse hook adds one to the test count when the tool is `Bash` and its `.tool_result` contains "test":

```bash
input=$(cat)
tool_name=$(echo "$input" | jq -r '.tool_name')

if [ "$tool_name" = "Bash" ]; then
  command=$(echo "$input" | jq -r '.tool_result')
  if [[ "$command" == *"test"* ]]; then
    count=$(cat /tmp/test-count-$$ 2>/dev/null || echo "0")
    echo $((count + 1)) > /tmp/test-count-$$
  fi
fi
```

A Stop hook then reads `/tmp/test-count-$$` and checks the number. Each event has one job in the example: SessionStart sets up tracking, PostToolUse tracks events and Stop verifies based on the tracking.